The cache behind Claude API prompt caching behaves like a lookup table. On an initial request, Claude carries out all of its usual preprocessing (tokenizing the prompt, creating embeddings, adding context) and stores the results instead of discarding them. Each entry pairs a message with the work already done on it. If that message shows up again while the entry is still alive, which is 5 minutes by default, Claude reuses the stored work.